**Q: Multi-agent on Claude Managed Agents, different tools per role. Example?**

`CMA_coordinate_specialist_team.ipynb` in anthropics/claude-cookbooks builds a heterogeneous team with the `multiagent` coordinator config. A coordinator runs three specialists, each with a scoped toolset: a web-search researcher, a file-reading librarian, and a rules-based pricer. Together they assemble a sales proposal.

Besides the `multiagent` field itself, the notebook covers the `thread_created` and `thread_message_received` event types and explains why per-role tool scoping matters. The roster also includes an `advisor` entry, which the coordinator consults before writing the proposal.